**I've had one giant Claude chat going for ages and I just keep adding to it. Each message is short, so it only has to process that little bit, doesn't it?**

No. Every turn of a conversation with Claude re-sends the whole context window, which is the size-limited space holding the conversation and anything else in context. A one-line follow-up travels along with everything that is already in the window.

This is one place where you may be using more tokens than you expect. It's worth being intentional about when to start a new session instead of extending the same chat by habit. Ask whether the accumulated context is still improving the answers, since more context is a tradeoff between cost and quality.